A developer who wants to go from Zoom credentials to a first working cobrowse session, started by the customer, can follow `get-started.md` in the `cobrowse-sdk` skill. Customer-initiated sessions are, in that guide's words, "the most common pattern" for the Zoom Cobrowse SDK. The skill belongs to the Zoom plugin, a partner-built Claude plugin in the anthropics/knowledge-work-plugins GitHub repository whose purpose is to help plan, build and debug Zoom integrations.